**Worked example: changing a plugin's MCP servers during a Claude Code session**

A developer maintains `my-plugin`, whose `.mcp.json` declares two MCP servers, `db` and `cache`. Claude Code names plugin servers `plugin:<plugin>:<server>`, so `/mcp` lists `plugin:my-plugin:db` and `plugin:my-plugin:cache`. An `mcp_tool` hook in the plugin names its server in this same colon-separated form.

**First change: edit one server.** The developer adds an argument to `db` and runs `/reload-plugins`. The reload applies. Because its configuration changed, `db` reconnects, while the untouched `cache` server holds on to its connection.

**Second change: remove a server.** The developer deletes the `cache` entry and reloads again. Once the reload applies, `cache` disconnects and `db` stays connected.

**Third change: switch to a packaged server.** The database server is now available as an MCPB file, a packaged MCP server with the extension `.mcpb` (`.dxt` is the older extension and is also accepted). The developer removes `db` from `.mcp.json` and points the `mcpServers` key in `.claude-plugin/plugin.json` at the bundle:

```json
{
  "name": "my-plugin",
  "mcpServers": "./servers/db.mcpb"
}
```

An `https://` URL to the bundle would be valid in place of the path inside the plugin.

The server's name now comes from the `name` field in the bundle's own manifest. The developer therefore checks that field and the listing in `/mcp`. If the bundle's manifest says `db`, the hook's reference to `plugin:my-plugin:db` still fits. Any other name means updating the hook.